**Zoom Video SDK on iOS: what order do I build things in?**

The iOS Video SDK skill in the Zoom plugin for Claude (in Anthropic's knowledge-work-plugins repository) lays out a primary implementation path of five steps:

1. The backend generates a short-lived Video SDK token.
2. The app initializes the Video SDK and registers delegates, the objects that receive the SDK's events.
3. The app joins the session with the user identity plus the token.
4. The app maps participant and media delegate events to UI state.
5. The app handles leave or disconnect with explicit cleanup.

Only the first step belongs to the backend; the other four happen in the iOS app. Delegates are registered before the join, and the final step applies to a disconnect as well as to a leave.